**How do I archive a credential in a vault through the Claude API?**

*I have a credential sitting in one of my vaults and want it archived. What's the call?*

Send a `POST` request to the credential's `archive` path. The Claude API offers this in beta as the Archive a Credential endpoint:

```
POST /v1/vaults/{vault_id}/credentials/{credential_id}/archive
```

Replace `{vault_id}` with the identifier of the vault that holds the credential, and `{credential_id}` with the identifier of the credential itself. On the Claude API the host is `https://api.anthropic.com`, and Anthropic's example request includes the beta header `anthropic-beta: managed-agents-2026-04-01`. A successful call answers with status 200 and a `BetaManagedAgentsCredential` object, which describes a credential stored in a vault.